**Q: I use `onFallback` in our PHP Claude integration. Does TypeScript have it, or is `onError` the equivalent?**

A: They're separate hooks on the client-side refusal fallback middleware (beta), each limited to one SDK. PHP's `onFallback` runs before every retry and receives the refused message, the fallback entry and that entry's index. It has no default. TypeScript's `onError` runs at a different moment: when a streamed refusal reaches your code. Its `kind` gives the reason as `no_credit_token`, `chain_exhausted` or `request_failed`, and if you don't set it, the error is logged. So `onFallback` announces a retry that's about to happen, while `onError` reports a streamed refusal that wasn't resolved.